When a crafted configuration for a local Model Context Protocol (MCP) server hides a harmful command, a one-click install could run it with no review. Requiring the client to stop and ask for approval first prevents that silent execution, though a user who accepts despite the warning still lets the malicious command run. This defense against arbitrary code execution is described in SEP-1024, created 2025-07-22 and applying to clients that support one-click local server configuration. Its status is Final, so protocol changes made afterward are tracked in the current specification instead.